A computer science student writing his first script against Zoom's document service has a table of short paths, such as one for creating a file, but no full web address to send a request to. The missing piece is the base URL. According to the Zoom Docs reference in the Zoom plugin, part of Anthropic's knowledge-work-plugins repository, the Zoom Docs API uses the base URL `https://api.zoom.us/v2`, and every endpoint path in the API begins with `/docs/`. He joins the two to get a complete address:

```
POST https://api.zoom.us/v2/docs/files
GET  https://api.zoom.us/v2/docs/files/{fileId}
POST https://api.zoom.us/v2/docs/exports
```

The shared `/docs/` prefix holds for files, collaborators, exports, imports, uploads and access settings alike. For authentication, the reference points to a separate file, `authentication.md`.